**My config says `claude-opus-4-5` and `claude-haiku-4-5`. Are those the right IDs for Claude Managed Agents?**

Add the date suffixes. The supported-model list for Claude Managed Agents (beta) names the two 4.5 models with dated IDs: `claude-opus-4-5-20251101` and `claude-haiku-4-5-20251001`. The other Claude 4-series entries carry no date. All six supported 4-series IDs are:

```
claude-opus-4-8
claude-opus-4-7
claude-opus-4-6
claude-opus-4-5-20251101
claude-sonnet-4-6
claude-haiku-4-5-20251001
```

That makes four Opus models, one Sonnet model and one Haiku model from the 4 series. The two dates differ, with `20251101` for Opus 4.5 and `20251001` for Haiku 4.5, so copy each ID separately instead of reusing one suffix.